**Q: `AADSTS500011` in one environment, `AADSTS50001` in another. Two separate bugs? Both happen while fetching an Entra token for Claude API federation.**

One cause, reported by two kinds of endpoint. Both codes accompany the "resource not found in tenant" error: managed identity endpoints return `AADSTS50001`, and the Entra token endpoint returns `AADSTS500011`.

Microsoft Entra ID issues a token only when the requested audience exists in your tenant as an app registration with a service principal. The error means the registration that represents the Claude API audience is missing there. No token request can succeed until it exists, so create the app registration and its service principal first, then retry. One registration serves every workload in the tenant.